Despite its name, `agent.updated` does not fire on every edit to an agent in Claude Managed Agents. This webhook type is sent only when a new agent version is published, and an update that creates no new version leaves it silent. It belongs to a set of four agent webhooks. `agent.created` reports a new agent, `agent.archived` reports archival, and `agent.deleted` reports permanent deletion, after which no object is left to fetch and the event is final.